**Dividing a big task**

When a job is large, one approach is to break it up and have several workers handle the parts simultaneously. The workers that share a split task and run in parallel are called subagents. A builder who wants to learn how to divide a big task across them will find the topic on Claude Academy, inside the collection named Build with Claude.